# Who does what in a dynamic workflow

Three parties share the work when an agent in Claude Managed Agents (beta, header `managed-agents-2026-04-01`) uses dynamic workflows. The feature belongs to the `multiagent_20261001` type, which Amazon Bedrock does not offer.

**The developer supplies the task and the guidance.** No endpoint exists for launching a run. The developer sends a `user.message` describing the job and can say, in that message or in the system prompt, what kind of job deserves a run. A contract-review agent might carry this instruction:

```text
When you're asked to review more than a few contracts, start a workflow run that reads them in parallel and combines the findings. Review one or two contracts yourself, without a run.
```

**The agent decides and writes the program.** Whether a run happens, and at what moment, is the agent's determination. What it writes is a *workflow*, a program that takes many agents through phases and combines what they return. This suits jobs made of many pieces, such as hundreds of documents to review or many sources to cross-check. The agents can work simultaneously, so the job can end sooner than if one agent handled each piece in turn. Permission policies do not gate the start of a run; they govern the tools that the run's agents call.

**The server executes.** It carries out the workflow in the background, and that execution is the *workflow run*. Meanwhile the authoring agent may continue working or end its turn.

**The developer then watches.** Run events come through the session's event stream. Each agent in the run works in a *session thread*, which can be listed, read and streamed. Every agent's thread in a multiagent session has a separate event stream, and developers can also interrupt or archive threads and handle tool permissions across them.